Sealed Safety Data is one of the data categories in Anthropic's Enterprise Frontier Safeguards (EFS), which is in beta. It consists of prompts, responses, and model reasoning, all encrypted in Anthropic's format. Its purpose is automated safety monitoring. Your team can't read Sealed Safety Data, and that stays true even when it sits in storage you own.